"Merge these notes" is the whole final instruction in a retail chain's store-sublease tracker, and its parser has no fixed structure to rely on. The Python service already summarizes chunks with Claude Opus 5.6; what it lacks is a firm prompt for the combining step of meta-summarization, where chunk summaries become one overall summary.

Anthropic's example wraps the joined `chunk_summaries` in `<chunked_summaries>` tags, lists the details to extract, and asks for bullets under an XML header per section:

```python
final_summary_prompt = f"""
You are looking at the chunked summaries of multiple documents that are all related.
Combine the following summaries of the document from different truthful sources into a coherent overall summary:

<chunked_summaries>
{"".join(chunk_summaries)}
</chunked_summaries>

Focus on these key aspects:
{details_to_extract_str}

Provide the summary in bullet points nested within the XML header for each section. For example:

<parties involved>
- Sublessor: [Name]
// Add more details as needed
</parties involved>

If any information is not explicitly stated in the document, note it as "Not specified". Do not preamble.
"""
```

The request's system prompt is "You are a legal expert that summarizes notes on one document."